The pitch-deck skill, part of the Pitch Agent plugin in Anthropic's financial-services GitHub repository, fills investment banking PowerPoint templates with data from files such as Excel or CSV. Its template population workflow has five phases, and the last is Phase 5, Final Verification. In that phase the skill tells Claude to run through the Final Quality Checklist before delivering the deck. It follows Phase 4, a loop that validates slides, fixes problems and repeats until the checks pass or escalation to the user is triggered.